"What is Claude Code?" is the opening part of Claude Code 101, a course on Claude Academy. It contains two lessons. The first shares the part's own title, "What is Claude Code?", and the second is "How Claude Code works". Both come before the part called "Your first prompt", where the course turns to installing the tool.